**Can a Claude Tag allow entry open SSH or port 8443?**

*Hi all! I'd love for Claude to reach an HTTPS service on 8443, SSH into a box, and call a machine on our private network. `ports` takes anything up to 65,535, so I just list the ports, right?*

That won't work in an environment that Anthropic hosts. There, an allow entry (a domain entry whose `action` is `{"type": "allow"}`) can't give Claude access to any of these:

- HTTPS on any port except 443
- A non-HTTP protocol, SSH being one example
- A private network address

All three of your cases fall on that list. The `ports` field does take numbers from 1 to 65,535, but listing a port doesn't lift these limits. The Claude Tag API is in beta and available only to Claude Enterprise organizations.